To bound the dollars that one Claude Managed Agents session may consume, use a session budget. To bound the length of one response from the Claude API, use `max_tokens`. The first concerns spend across a session and the second concerns the size of an individual reply, so each belongs in its own place. For a last line of defense behind those two settings, the Claude Platform provides the workspace spend limit.